**Do I pass a beta value when calling memory store methods through the SDK?**

*Hi! I'm adding a memory store to my Claude Managed Agents project, and I noticed memory has a differently named header from everything else. I'd hate to get this wrong. Should I be putting it into each SDK call myself?*

You can leave it out. The Anthropic SDK sets `agent-memory-2026-07-22` automatically on `client.beta.memory_stores.*` calls. That value is the beta header that enables Memory Stores within Managed Agents, which is in beta, and the SDK applies it to every method in that namespace.

The thing to avoid is adding the other Managed Agents header, `managed-agents-2026-04-01`, to those calls. The request would then carry both values, and a memory store request with both returns a 400.